An agency owner bills clients per agent job and has been estimating tokens and time with a home-made counter. He wants figures for each job from the platform itself.

Each job is a Managed Agents session, and the Claude API's beta Get Session endpoint, `GET /v1/sessions/{session_id}`, returns its consumption in a `usage` object:

```json
"usage": {
  "active_seconds": 0,
  "cache_creation": {
    "ephemeral_1h_input_tokens": 0,
    "ephemeral_5m_input_tokens": 0
  },
  "cache_read_input_tokens": 0,
  "input_tokens": 0,
  "list_cost": { "amount": "2500", "currency": "USD" },
  "output_tokens": 0,
  "server_tool_use": {
    "web_fetch_requests": 0,
    "web_search_requests": 3
  }
}
```

Token counts cover input, output, cache reads and cache creation. The `list_cost` object pairs an `amount`, which is a string that his code must parse, with a `currency`. Web fetches and web searches are counted under `server_tool_use`. Timing also appears in a separate top-level `stats` object, which gives `active_seconds` and `duration_seconds`.